The tool runner and the driver are two separate parts of an agent built on the beta browser or computer toolset in Anthropic's Python and TypeScript SDKs. The tool runner comes with the SDK and can run the agentic loop on your behalf. The driver operates the browser or desktop, and supplying it is the developer's responsibility, either by taking one from a provider or by writing one.